An IT analyst supporting a research group notices that a freshly merged protocol file is only 900 lines long. A researcher asks him whether that looks right.

The clinical-trial-protocol skill in the anthropics/healthcare GitHub repository gives reference figures. Its Step 5 quality checks, which apply to the concatenated `protocol_complete.md`, treat a file size of 500KB-2MB as typical and a line count of about 5,000-15,000 lines as appropriate. Step 5 checks size and line count to ensure that all content was included in the merge.

At 900 lines, this file sits far below the expected range. The same checklist calls for confirming that all 12 section headers are present and that no content was truncated, so the analyst can check those points next in `waypoints/protocol_complete.md`.